**Where timeouts and releases are counted on a self-hosted runner**

When a Claude Code self-hosted runner (public beta, Team and Enterprise plans) releases a session because it hit the idle timeout, the retire time or the `--kill-session-after-min` limit, the runner treats that as handing the slot back cleanly. A startup timeout gets the same treatment, as does a server-side deassign that the poll loop spotted before the session's child process exited. All of these share a category with a child that exits by itself with code `0`, and with a session archived or deleted while its child was connected. The Prometheus counter for that category is `sessions_completed_total`.